**Q: I'm new to the Claude API. I got a 404, but I copied the URL carefully. Doesn't 404 mean the address is wrong?**

A wrong address is only one cause. The Claude API returns 404 with the error type `not_found_error` in three situations: the endpoint is unknown, the model is not found, or the model is not available to your organization.

With a correct URL, look at the `model` value next. A typo such as `claude-sonnet-4.6` instead of `claude-sonnet-4-6` produces a 404. A real model that your organization cannot use returns the same response as a nonexistent one, with a message starting `model: <id>`. Call `GET /v1/models` to see which models your organization can use. A 404 is not retryable.